**Q: A reviewer said my Claude API eval needs "metrics hygiene." Never heard the term. What am I supposed to do?**

Go through each performance metric, meaning tokens, cost and latency, and check that it reflects the model under test and not the rig around it. The rig is your own scaffolding: retry logic, queues, run order, token estimates. A latency figure that includes backoff sleeps, for example, partly describes your runner. This matters because the question behind most evals is some form of "what quality can I get for what cost and latency?" Pass rate alone rarely answers that, so the performance numbers take part in the decision and need to be as trustworthy as the quality score.